Quotes from a solar-installation marketplace occasionally come out incomplete. The pattern traces back to sales staff who shelve a customer's agent job as soon as the chat goes quiet, while background comparison work is still under way.

The marketplace runs on Claude Managed Agents, where a session can have workflow runs open. Archiving does not preserve them: when `client.beta.sessions.archive(session.id)` in the TypeScript SDK succeeds, it ends the open run. The call might instead fail with a 400, as might a delete, even when the session's status is `idle`.

Two preparations are available before an archive or a delete. The client can ask the agent to stop its runs, which suits an abandoned quote. It can also wait until every run has ended, which suits a quote whose results are still wanted. Checking that the status is not `running` is insufficient while a run is open.